**How to configure an agent's web tools in the Claude Console (Claude Managed Agents)**

You can restrict an agent's `web_search` and `web_fetch` tools without writing code. The Console settings correspond to the tools' entries in the `configs` array of the agent toolset, `agent_toolset_20260401`, which is where Claude Managed Agents (beta header `managed-agents-2026-04-01`) keeps domain lists, the cap on fetched content and search localization.

1. Open the agent form and find the **Built-in tools** card.
2. On the `web_search` row, enter allowed or blocked domains for searching.
3. On the `web_fetch` row, do the same for fetching.
4. Switch to the **Raw** view of the agent's configuration for the other two settings. Put `max_content_tokens` on the `web_fetch` entry to cap the page content added to the context, and `user_location` on the `web_search` entry to localize results.
5. Check the **Capabilities** page of the Console, where the organization's web settings live. They apply to sessions too.

Step 5 matters because an administrator's choice can override a correct agent configuration:

* With web search disabled for the organization, each `web_search` call gives the agent an error result. The session does not end.
* With web search domains restricted for the organization, a result reaches the agent only if the organization's restrictions and the agent's own lists both permit it. Allowing a site on the agent form does not bring back a site that the organization excludes.
* With web fetch turned off, each `web_fetch` call likewise returns an error result to the agent, and the session carries on.

A session that keeps running is therefore no evidence that its web tools work. Look at the tool results when you test the agent.